Two former teachers are starting an education company with no employees. Their list for the month includes building the product, finding out who would buy it, understanding rival companies, preparing something to show investors, and keeping routine chores from eating their days. They want to know which items a machine could take on.

According to Anthropic's "The Founder's Playbook: Building an AI-Native Startup," in 2026 AI can do five kinds of startup work. It can write production code, conduct market research, synthesize competitive landscapes, draft investor materials, and automate operational workflows. Each matches a line on the teachers' list: production code covers the product, market research covers the buyers, a competitive landscape is a combined picture of the rivals, investor materials serve the pitch, and operational workflows are the recurring chores of running the company.